When a user of Anthropic's claude-for-legal privacy plugin says "update my profile", "edit my playbook", "change my [thing]" or simply "customize", they are asking to adjust part of their saved setup. That part might be matter workspace paths, the process for data subject access requests (DSARs), the house style for privacy impact assessments (PIAs), privacy policy commitments, the data processing agreement (DPA) playbook, escalation contacts or risk posture. The privacy-legal skill intended for these requests is `customize`, invoked as `/privacy-legal:customize`.